Sofia is sketching an insurance-claims assistant on a whiteboard. It has to find similar past claims, spot linked accounts, stop for an adjuster on doubtful ones, and remember what was decided. Her draft already has four separate systems.

The Claude Cookbook pattern for Claude Managed Agents with MongoDB Atlas covers this in four parts:

1. **Connect** through a credential-safe data path, with the MongoDB secret on her side.
2. **Retrieve** with pipeline builders for vector search, full-text search, hybrid reciprocal rank fusion (RRF, which fuses vector and full-text results) and graph traversal.
3. **Gate** risky decisions behind `requires_action`, the native pause in which the session waits for a human answer.
4. **Persist** decisions, an append-only audit trail and AP2 receipts in the same cluster the agent retrieves from.

The worked example reviews fraud in Python with `pymongo`, but the patterns are vertical-agnostic.